**`ANTHROPIC_DEFAULT_SONNET_MODEL` and the auto mode classifier**

`ANTHROPIC_DEFAULT_SONNET_MODEL` pins a model in Claude Code, but version 2.1.288 (October 2, 2026) introduced an exception for the client-side auto mode classifier, the safety classifier that auto mode uses. When the pin named Claude Sonnet 5.5 or Claude Opus 5.5, the classifier ignored it and used Claude Sonnet 5 instead.